**What the summary-indexed vector database embeds and stores**

The summary-indexed vector database in the Claude Cookbook retrieval augmented generation (RAG) guide (July 2, 2024) joins each chunk's heading, original text and Claude-generated summary into one string and embeds it through the Voyage AI API. Next to the embeddings it stores the full metadata for every chunk, summaries included. The Python code that builds the strings is:

```python
texts = [
    f"{item['chunk_heading']}\n\n{item['text']}\n\n{item['summary']}" for item in data
]
```